An algebra teacher, between periods, types to Claude, "I need to see who got it before I move on." She never names the kind of material she wants. That sentence is listed as an implicit signal in the description of `k12-check-for-understanding`, one of the agent skills Anthropic includes with Claude for Teachers.

The skill also triggers on direct requests: an ask to create, write, generate or design a check for understanding, formative check, quick check or exit ticket for a math concept or standard. Timing is part of the description too. It says to load the skill before asking any clarifying question about grade, standard or topic. So even though the teacher's message names no grade or standard, the skill is to be loaded first, and its own rules then govern whether a question gets asked.